**The `preserved-thinking-migration` prompt: order of steps**

`/claude-api preserved-thinking-migration` is a Claude Code prompt that checks your code for preserved thinking. Run `claude update` beforehand, then enter the prompt inside the repository that builds your Claude requests:

```text
/claude-api preserved-thinking-migration
```

The spots that need fixing are wherever code changes `system`, `tools`, or an earlier message from one request to the next, since those changes make thinking blocks fail the prefix check.